Product and consumer protection law moves, so some rules may have shifted since a model was trained. Anthropic's claude-for-legal repository on GitHub singles out four areas as the likeliest to have changed: AI transparency and synthetic content, children's online safety, FTC §5 and dark patterns, and platform and intermediary liability. They are collected in the product-legal plugin's "Product Legal Currency Watch", stored at `references/currency-watch.md`, which was last verified on 2026-05-10 and states that it is current as of May 2026.